A kiosk app for museum visitors calls the Claude API and, as a home-made safeguard, compares the server's certificate with a copy baked into the app. The maintainer wants to know whether upcoming changes affect this check.

They do. Fixing a client to one specific certificate is called pinning, and the TLS certificates for `api.anthropic.com`, `platform.claude.com`, and `claude.ai` are moving to P-384 keys. P-384 is the curve also named `secp384r1`. Most clients need no changes, but two actions are due now:

- Remove pins on leaf (server) or intermediate certificates.
- Confirm that the client, and any proxy in the path, supports P-384.

For the second, request `https://code.claude.com/docs`, which uses P-384, with the client, proxy, and TLS settings that the kiosk uses for Claude.